**`registerAppTool()` and `registerAppResource()`**

`registerAppTool()` and `registerAppResource()` are server helpers in the MCP Apps SDK, the SDK for building interactive UI that an MCP server renders in a Claude conversation. On your MCP server, `registerAppTool()` registers tools and `registerAppResource()` registers resources. Both generate each host's metadata for you. As a result, you register tools and resources once, and the registration serves Claude and other hosts that support MCP Apps.